A key that carries only `write:members` can set a Claude Enterprise member's role to `user` through the Admin API, as this Anthropic Python SDK example does:

```python
import anthropic

client = anthropic.Anthropic()

client.organization.users.update("user_01AbCdEfGhIjKlMnOpQrSt", role="user")
```

The same key falls short for `client.organization.users.update("user_01AbCdEfGhIjKlMnOpQrSt", role="managed")`. The `managed` role hands the member whatever permissions the custom roles on their groups grant, so assigning it calls for a second scope alongside `write:members`, namely `write:rbac_groups`.